Being approved is only half of what a platform needs to reach the list of customers eligible for Enterprise Frontier Safeguards (EFS); it must also accept the EFS terms. After both are done, no EFS-specific download calls have to be learned, because the requests match those for zero data retention (ZDR). One download per version is the expected practice, along with keeping the ID of each version. The resource fetched this way is Anthropic's eligibility list.